Shutting down a pilot for a school-bus routing tool should take one command, but the teardown halts and the state file still lists the pilot's machine identity and trust rules.

The engineer sees this from the Anthropic Terraform provider:

```text
Cannot tell whether the resource exists
```

On the Claude API, a federation profile or login without `org:admin` gets "not found" for service accounts, workspace service accounts and federation resources. So does an `org:admin` login whose owner is no longer an organization admin. When Terraform already manages such resources, it can't tell whether they still exist. `terraform plan`, `terraform apply` and `terraform destroy` all stop with an error like this one and leave the resources in state.

To continue, he gives the provider block that manages them a credential with `org:admin`. Its user or service account must have the admin organization role. Then he reruns `terraform destroy`.